**How do I attach one more workspace to a telemetry destination through the Claude API?**

Use the Add a Telemetry Destination Workspace endpoint in the Claude API's organization endpoints:

```
POST /v1/organizations/telemetry_destinations/{destination_id}/workspaces/{workspace_id}
```

A telemetry destination is the target that receives your workspaces' spans, and its workspace list controls which workspaces it covers. Each call puts exactly one workspace on that list. Both IDs go in the URL: the destination's `tdst_...` ID first, then the workspace's `wrkspc_...` ID.

Check the destination's mode before calling. On an `include` list, the added workspace starts sending spans there, while on an `exclude` list it stops. A destination whose `workspaces.type` is `all` has no list, and the call returns 400.